Correct answers at every position in a 200K context, with no modification to the original needle-in-a-haystack prompt format, were what Anthropic saw when the target sentence belonged in its document. Anthropic shuffled the order of Paul Graham's essays and asked "What did the author do a few hours before the Yahoo acquisition was announced?", a question answered near the opening of Graham's essay about Viaweb, where he describes taking a snapshot of Viaweb's site in June 1998. The model tested was Claude 2.1, in the Yahoo/Viaweb example Anthropic described on December 6, 2023.